The team behind an automated bug-fixing service pinned its Claude model version long ago and assumes that a newer one would raise the bill. Anthropic's measurements on Claude Platform often showed the opposite. Among the upgrades tested, a newer model cost up to 40% less on typical workloads and up to 87% less per solved task on a coding benchmark. SWE-bench Pro and Terminal-Bench 3 showed no quality loss, most upgrades brought a gain, and latency was neutral.

An upgrade is still no guarantee. Two of the upgrades cost more in some tests, and Claude Fable 5.2 posted a lower score on one research benchmark.

The team should therefore test on its own work: pull bug reports from production logs, run old and new models with passing tests as the check, and compare cost per completed task. The winner runs in shadow on a slice of traffic before cutover.